**`~/.claude/agent-memory/` in Claude Code**

`~/.claude/agent-memory/` stores knowledge for Claude Code subagents whose frontmatter includes this line:

```yaml
memory: user
```

The storage applies while auto memory is on, and the knowledge persists across all projects. When such a subagent runs, the first 200 lines of its `MEMORY.md`, capped at 25KB, load into its system prompt. Project-scoped subagent memory has a different home, the project's `.claude/agent-memory/` directory.